Some MCP servers are open, while others limit the clients that may connect. With the competing registration approaches, supporting both situations means that clients and servers build separate mechanisms for each. One approach covers both: the client publishes its metadata at an HTTPS URL that doubles as its identifier, and each server applies its own trust criteria. This unified mechanism is the OAuth Client ID Metadata Document, and SEP-991 (Model Context Protocol, created 2025-07-07, status Final) cites the unification as an argument in its favor.